# Code review: tests for a Claude Code mod

These comments concern tests written with the `claude-code/testing` kit for a Claude Code mod whose `/grade` hook calls `$.model.complete` and returns `Passed` when the reply starts with `PASS`, or `Try again` otherwise.

```typescript
import { expect, mock, test } from 'claude-code/testing'

test('grading', async ($, on) => {
  const store = mock.store(on, { count: 7 })
  on('model.complete', () => ({
    value: {
      isAnswered: true,
      text: 'PASS\nNice sentence.',
      usage: { input_tokens: 10, output_tokens: 5, cache_read_input_tokens: 0, cache_creation_input_tokens: 0 },
    },
  }))
  const answer = await $.command.run({ command: 'grade', args: 'The cat sat on the mat.' })
  expect(answer.text).toBe('Passed')
})
```

**The `store` variable.** Remove the assignment. `mock.store(on, { count: 7 })` answers the mod's `$.store` from a store holding those entries at the start, but it returns nothing. Asserting on saved data requires writing the two `store` stubs by hand.

**The model stub.** This fixed reply is right: no model runs, and the hook receives the object inside `value`. Only one branch is covered, though. Add a separate test whose stub text begins with `FAIL` and expect `Try again`.

**Your question about `$`.** You asked whether this is the object that hooks use. It isn't the mods API; the test's `$` acts as Claude Code. `$.command.run` fires `command.run` through the mod's hooks and resolves to the result, and `$.tool.call`, `$.prompt.submit`, `$.session.start`, and `$.turn.complete` do the same for their events. A settings hook event is fired with a `$.classic` method such as `$.classic.Stop`.

**The planned conversation row.** Once the mod records grades with `$.session.append`, use `mock.session(on)`. Unlike the store mock, it returns an object: a mock session whose `appended()` method gives the added rows in oldest-first order. Confirm that the machine running the tests has Claude Code v2.1.293 or later, which this mock requires.